A 150-line target governs the protocol summary that opens a generated clinical trial protocol. It is split three ways: a synopsis of about 50 lines, a schema of about 30 lines, and a Schedule of Activities (SoA) of about 50 lines, numbered 1.1, 1.2 and 1.3. These targets come from Step 2, "Clinical Protocol Foundation", of the clinical-trial-protocol skill in Anthropic's anthropics/healthcare repository on GitHub, which directs Claude to write them as Section 1, PROTOCOL SUMMARY.